**We haven't set up identity federation, and I'm just testing from my laptop. Am I locked out of calling our tunneled MCP server through the Messages API?**

You have other options. MCP tunnels on Claude Platform (research preview) require the request to run in the workspace where the tunnel was created, and apart from a Workload Identity Federation token, three credentials meet that rule:

- a CLI sign-in token for that workspace
- a Developer API key scoped to that workspace
- a Developer API key scoped to the organization, sent with the `anthropic-workspace-id` header set to that workspace

Check the scope of any key you pick up. A workspace-scoped key has to match the tunnel's workspace, and an organization-scoped key qualifies only when the header names that workspace.